Both Claude Platform and Claude Enterprise can use a Model Context Protocol (MCP) server that stays inside a private network. An agent that you built can reach such a server from the first product, and a colleague in claude.ai can use it from the second. The feature behind both cases is MCP tunnels. Maturity is not the same on the two sides: Claude Enterprise lists the feature as available, whereas the Claude Platform offering is still a research preview.